**Questions and Answers on Zoom Contact Center Scopes in the Zoom Plugin for Claude**

*Where do these scope names come from?*
They come from a granular OAuth scopes reference shipped with the Zoom plugin, a partner-built Claude plugin kept in Anthropic's knowledge-work-plugins GitHub repository. The reference cites developers.zoom.us and matches API endpoints to scopes, which are OAuth permission strings. The usual Contact Center shape is `contact_center:<action>:<resource>:admin`. In the Recordings, Regions, Reports, Roles, Routing Profiles, SMS and Skills groups the action is read, write, update or delete, and one Regions scope spells update as `udpate`.

*Does every scope in those groups end in `:admin`?*
No. List a user's recordings and List queue recordings each show the non-admin `contact_center:read:list_recordings` beside `contact_center:read:list_recordings:admin`. List recordings and List engagement recordings show the admin version alone.

*Is there a different scope for each way of deleting recordings?*
According to the reference, there is just one. Deleting a single recording, an engagement's recordings, a queue's recordings or a user's recordings all map to `contact_center:delete:recording:admin`.

*Which Reports V2 (CX Analytics) endpoints lack a dataset scope?*
Three of them do. List operation logs is paired with `contact_center:read:operation_logs:admin`. List historical engagement log data is paired with `contact_center:read:engagement_log:admin`. List historical Zoom Phone to Contact Center call journey data is paired with `contact_center:read:call_journey_log:admin`.

*Which scopes handle role membership?*
Membership has scopes apart from those on the role itself. The reference gives `contact_center:write:role_user:admin` for Assign a role, `contact_center:delete:role_user:admin` for Unassign a role, and `contact_center:read:list_role_users:admin` for List users of a role.